Two sister garden-center chains compare notes. Each has a login server whose address filter turns away Anthropic's traffic, and each is about to register a stock-count tool in claude.ai. One assumes that it can copy the other's steps.

Both use a Claude Enterprise MCP tunnel, and neither should follow the standard connector steps. When the OAuth authorization server is internal or its source-IP allowlist blocks Anthropic, two cases replace those steps:

- **No tunnel route for the authorization server.** The first chain is here, so it sets up OAuth sign-in in place of the standard steps.
- **A route, but no split metadata.** The second chain is here, so it sets the **Tunnel OAuth configuration**, the option that the standard steps leave off.

Only the remaining case, a route plus split metadata, returns to the standard steps, after a check of `authorization_servers` in `/.well-known/oauth-protected-resource`.